# How to keep a busy Claude Code agent view tidy

Agent view (`claude agents`, research preview) lists your Claude Code background sessions as rows. These steps help once you run several of them regularly.

1. **Decide how many to run at once.** Rate limits apply to background sessions. They draw on your subscription usage exactly as interactive sessions do, so ten agents in parallel use quota about ten times as fast as a single one.

2. **Pin the sessions you revisit.** Attaching opens a row's full conversation. If a `Session is starting` note appears after you attach, wait while the supervisor, the process behind background sessions, restarts that session's process. Pressing `Ctrl+T` in agent view pins a session and keeps it responsive.

3. **Commit before you delete.** When a session edited files in its own git worktree, commit those changes first. Deleting the session in agent view also removes the worktree that Claude created for it.

4. **List what was left behind.** Some worktree directories survive deletion, and `.claude/worktrees/` can fill up with them. From the project directory, run:

   ```bash
   git worktree list
   ```

5. **Remove each leftover entry.**

   ```bash
   git worktree remove <path>
   ```

6. **Inspect the folder directly.** `git worktree list` omits directories that git no longer recognizes. Compare its output with the contents of `.claude/worktrees/` and delete those unlisted leftovers yourself.